**The whole catalog folder has moved**

Lucia, a freelance web designer, keeps her Claude Code add-on collection in a folder on her own machine. After she reorganized her projects onto a new drive, Claude Code showed:

```text
Marketplace directory not found at path: <path>
```

Her collection is a marketplace, the kind of catalog Claude Code installs plugins from, and this message means the marketplace's own directory is missing. For a marketplace added from a local path, that directory moved or was deleted. It differs from `Plugin directory not found at path: <path>`, which concerns one plugin's folder inside a marketplace.

Lucia can restore the directory at its old path. To keep the new layout, she removes the marketplace with `/plugin marketplace remove <name>` and adds it again from its new location. The shell's remove command, `claude plugin marketplace remove <name>`, uninstalls the marketplace's plugins, so they need reinstalling afterward.